`/claude-api` followed by a plain-language request puts Claude to work on adopting Claude Opus 5.6. For an existing project, one request performs the migration:

```text
/claude-api migrate this project to claude-opus-5-6
```

For a fresh start, another builds something new:

```text
/claude-api build a small app that uses claude-opus-5-6
```

The command also handles requests to list what would break in a move and to update a project's prompts for the model.